**Go says `unknown field` on a Managed Agents union: check the `s`**

Either `unknown field` or `undefined` can appear in Claude Go SDK v2 when code uses one release's spelling against another release. Six beta union field names carry a stray `s` in older v2 versions and lose it in the latest, so try the alternative. The latest Managed Agents names are `OfBetaManagedAgentsAgent` and `OfBetaManagedAgentsAdvisor` (formerly ending in `Agents` and `Advisors`, with constructors renamed to match), `OfBetaManagedAgentsMultiagentSelf` (formerly `Selfs`), `OfBetaManagedAgentsAgentWithOverrides` (formerly `Overridess`) and `OfBetaManagedAgentsModelConfigEffortBetaManagedAgentsEffortLevel` (formerly with `ModelConfigs`). The last three have no v2 constructor.